When a user of Anthropic's long-horizon coding agent demo needs a `BUILD_PLAN.md` for a new project, Claude helps write it by working from a template that explains what belongs in each part and flags CI/CD compatibility concerns. The demo was made for AWS re:Invent 2025, and its code is now archived and unmaintained. The template lives at `prompts/BUILD_PLAN_TEMPLATE.md` in the GitHub repository anthropics/riv2025-long-horizon-coding-agent-demo.